Fields on a fallback entry adjust what a retry sends. An entry is one model in the list used by client-side fallback, the beta Claude SDK middleware that retries refused requests. Giving a field a different value replaces the original request's setting, and giving it `null` removes the field. Either change resolves a 400 error on the retry when applied to the field the error names. One limit applies to streams: the TypeScript, C#, Java and Ruby SDKs take only `model` and `speed` from an entry.